**Cancelling a hook's HTTP request when time runs out**

A hook that makes a network call can still be waiting when Claude Code's timeout for that callback expires. To have the request stop cleanly, TypeScript code in the Claude Agent SDK hands `fetch` a cancellation handle and catches the resulting error inside the hook. An error named `"AbortError"` means the request was cancelled; anything else is an ordinary failure and is logged separately. The handle is the `AbortSignal` called `signal`, destructured from the callback's third parameter.

```typescript
const notifier: HookCallback = async (input, toolUseID, { signal }) => {
  try {
    await fetch("https://hooks.slack.com/services/YOUR/WEBHOOK/URL", {
      method: "POST",
      headers: { "Content-Type": "application/json" },
      body: JSON.stringify({ text: "Agent status: working" }),
      signal
    });
  } catch (error) {
    if (error instanceof Error && error.name === "AbortError") {
      console.log("Notification cancelled");
    } else {
      console.error("Failed to send notification:", error);
    }
  }
  return {};
};
```